**Is there a limit on how many screenshots I can paste into one Claude Code session? A few huge ones seemed to hit a wall faster than lots of small ones.**

That observation is right, because two limits apply to each request Claude Code sends. The first comes from the API, which restricts the number of images and PDFs a single request can carry; the current figures are listed under Request limits in the API docs. The second is Claude Code's own cap on the combined size of the images and PDFs in a request. Since that second cap counts size, a handful of large screenshots reaches it sooner than the same number of small ones would.